The finance lead at a board-game publisher wants to know whether their rules-explainer bot is still paying full price for the 60-page rulebook it sends with every question. The developer has been comparing monthly invoices and can't tell.

The Claude API reports the answer on each response. Prompt caching stores a repeated request prefix so later requests can reuse it, and in the Python SDK three fields on `response.usage` show how the input was billed:

```python
print(response.usage.cache_creation_input_tokens)
print(response.usage.cache_read_input_tokens)
print(response.usage.input_tokens)
```

`cache_creation_input_tokens` counts tokens written to the cache, at about 1.25x cost. `cache_read_input_tokens` counts tokens served from the cache, at a reduced price that differs by model. `input_tokens` counts uncached tokens, billed at full cost. When the rulebook is being reused, repeated questions show a nonzero `cache_read_input_tokens`.